`computer_20251124` is the earlier computer use tool type, and Claude Mythos 5.2 rejects it with a 400 error on every platform except Amazon Bedrock. Its replacement is the toolset `computer_toolset_20260801`. Developers migrating from Claude Mythos 5.1 declare that toolset in `tools` in place of the older entry and also update their agent loop to work with the toolset. On Amazon Bedrock the earlier tool still works with Claude Mythos 5.2.